A bare ID string is the quickest way to attach an existing agent to a Claude Managed Agents session in PHP:

```php
agent: $agent->id,
```

That line says nothing about the agent's version. To hand `$client->beta->sessions->create` the version along with the ID, and to do it through a typed object, a developer on PHP SDK 1.0.0 or later writes:

```php
agent: BetaManagedAgentsAgentParams::with(id: $agent->id, version: $agent->version),
```

The class doing the work in the second form is `BetaManagedAgentsAgentParams`, and either form is accepted as the session's `agent` argument.